Tomasz scores short films and has been asked by a director what a particular cue is "doing" in a scene. His usual answer lists the instruments and the tempo, and the director looks unsatisfied each time.

The Creative Value Lens, taught in Claude Academy's AI Fluency for Creative Work course, gives him a better starting point. The lens names three kinds of value in creative work, and the one that matches the director's question is Creative Expression, often shortened to Expression. Expression is the experience the work produces. For Tomasz, that means describing what happens to someone who hears the cue, such as a slow dread that builds before the door opens, instead of describing how he assembled it. The other two dimensions of the lens, Human Connection and Distinctiveness, cover the relationship the work facilitates and what makes it unlike any other work.